A language-learning company upgraded its agent server in March, replaced a leaked signing key in April, and now wants to return to the earlier release because of a bug. The saved configuration for that release dates from before the leak.

Rolling back an upgrade of self-hosted Claude Managed Agents starts the old release from its old values files or Compose directory. Those may hold or name an earlier agent identity signing key, the private key that signs tokens naming agents. If they do, the team has two fixes to make:

* First replace the earlier key with the key in use and its files.
* Match `published_key_files` to the settings in use, because the old list can return a leaked key to your key set.

The same check applies to a rollback after a planned key change.